**List RBAC Role Permissions (Claude API)**

List RBAC Role Permissions belongs to the Claude API's organization endpoints and lists the permissions that an RBAC Role grants. It is a `GET` request whose path identifies the role and then ends in `/permissions`:

```
GET /v1/organizations/rbac_roles/{rbac_role_id}/permissions
```

Here `{rbac_role_id}` is the ID of the role whose permissions are listed.